Salesforce reached 80 to 90% API coverage across its decades-old products in months instead of a year. The figure comes from the Salesforce episode of Office Hours with Boris Cherny, an interview series on claude.com. That episode features two guests from the company: Muralidhar Krishnaprasad, President and CTO, and Richard Pack, Distinguished Architect, who also discuss Salesforce engineers' use of Claude Code.